Concert tickets go on sale in twenty minutes, and the venue's seat-finder chat on `claude-haiku-5-5` is returning 400 errors about thinking blocks "bound to a different conversation". There is no time to hunt for the code that altered the history.

The Claude API can drop the invalid thinking blocks and let the request through. The developer adds the beta header `anthropic-beta: thinking-binding-controls-2026-08-01` and this setting to every later request in each affected conversation:

```json
{
  "thinking": {
    "type": "adaptive",
    "block_binding": {
      "prefix_mismatch_behavior": "drop_block"
    }
  }
}
```

The errors stop, though costs can rise and output quality and latency can be affected. Two cases call for removing the thinking by hand instead: the change was the removal of a secret, personal data or injected text, or the requests turn thinking off. Making the code append-only remains the long-term fix.